**The same job postings keep failing my schema on Claude Opus 5.6, however often I retry. They're the ones that list no salary. Should I add more retries?**

Change the schema instead. With structured outputs or strict tool use, a schema that requires a value missing from the input text leaves Claude Opus 5.6 with a problem: the model can make up a value, or it can fail to match the schema. A retry might not help.

Make the salary field optional, or allow it to be `null`. Check your prompt against the schema too. If the prompt tells the model to return `null` when a posting has no salary, the schema must allow `null` for that field.